**Why the Claude API rejects a computer use or browser use result**

An application runs a member tool such as `screenshot` or `navigate`, returns a `tool_result` with the correct `tool_use_id`, and the result is rejected. One cause is specific to the computer use and browser use toolsets: their results must repeat a value from the `tool_use` block that requested the call. The fix is to copy that block's `toolset_name`, which is `"computer"` or `"browser"`, onto the `tool_result`.